If your trouble with Claude Code concerns your account, a bill, or a subscription, commands like `/doctor` and `/feedback` aren't the route to take. Contact Anthropic support instead. To learn the steps, and to see who is able to reach a human agent under each plan, read the "How to get support" article on support.claude.com.